**Q: A plugin hook can't rename a tool after sec-default has approved its registration, right?**

Correct. Claude Code's engine pins the tool's name at the `tool.register` event. If a hook beneath the sec-default mod hands on a different name, that hook fails and the chain goes on without it. The name that sec-default, the built-in security default for organizations, judges is therefore the name that gets registered. A tool that was registered earlier is also covered: it is judged again at `tool.list`, the event whose answer is the session's tool pool for the model and for every agent.